**Session attributes on Claude Managed Agents spans**

`anthropic.session.id` and `gen_ai.conversation.id` are the two session attributes that OpenTelemetry spans carry in a Claude Managed Agents session. The first holds the session ID, and the second holds the ID of the session thread. They matter because one session doesn't always sit in one trace: its spans can be spread over several traces. To put together a view of the whole session, such as a transcript, group the spans by these two IDs.